**Fixing an unrecognized `betas` argument in a Skills request**

When a request for Claude's Skills fails because `betas` is not recognized, the Skills cookbook in anthropics/claude-cookbooks attributes the problem to the method being called. A line such as `client.messages.create(container={...}, betas=[...])` uses the non-beta namespace, which does not recognize that parameter. The remedy in the cookbook's CLAUDE.md is to insert `beta` into the path, giving the working form `client.beta.messages.create(container={...}, betas=[...])`.